**Which terms govern our use of Claude Platform OAuth? Is there a separate status I should know about?**

Claude Platform OAuth is a Beta Service, meaning prerelease software. Anthropic provides it under your agreement with Anthropic, such as the Commercial Terms of Service (`https://www.anthropic.com/legal/commercial-terms`), and under the Service Specific Terms (`https://www.anthropic.com/legal/service-specific-terms`).

The beta status comes with two warnings. Endpoints, parameters and behavior can change during the beta, so a URL such as `https://auth.claude.com/v1/oauth/token` or a request parameter that works today may be different later. The service also might not be suitable for production use, which is worth weighing before you put a customer-facing flow on it.